**Annotated listing: the Python session tool runner for Claude Managed Agents, line by line**

The session tool runner is an SDK helper, under `client.beta`, that executes a session's allowed custom tool calls. A custom tool is one declared on the agent with `"type": "custom"` and implemented in your own code. The listing assumes that `session` exists and that its agent declares a custom tool called `run_tests`.

```python
import asyncio

from anthropic import AsyncAnthropic, beta_async_tool

@beta_async_tool
async def run_tests(test_path: str) -> str:
    return "All 42 tests passed."

async def main() -> None:
    client = AsyncAnthropic()
    runner = client.beta.sessions.events.tool_runner(session.id, tools=[run_tests], max_idle=None)
    async with asyncio.TaskGroup() as group:
        running = group.create_task(runner.until_done())
        await follow_session(client)
        running.cancel()

asyncio.run(main())
```

*The import.* `AsyncAnthropic` and `beta_async_tool` both come from the top-level `anthropic` package. Install the latest release: an older runner can execute a call that was denied.

*The decorated function.* It is an `async def`, it carries `@beta_async_tool`, and its name is the name that the tool has on the agent. The value it returns is the tool's result.

*The runner.* `tool_runner` receives the session ID, the list of tool functions and `max_idle=None`.

*The task group.* `asyncio.TaskGroup` requires Python 3.11 or later. `group.create_task(runner.until_done())` starts the runner concurrently with the next line.

*`follow_session(client)`.* The SDK does not supply this function. It is your event loop, written with the same async client, and it sends the `user.message`.

*`running.cancel()`.* This line executes as soon as `follow_session` returns, and it stops the runner. If `follow_session` gave up after one dropped stream, the runner would be cancelled in the middle of the turn, so the function has to keep reconnecting until the turn is over.